**Unlisted directories under srt's Windows profile grant**

Anthropic Sandbox Runtime's profile grant on Windows (alpha) makes only its listed directories readable to sandboxed commands. Unlisted ones, such as the user's documents, projects, `%APPDATA%\Code` and `%APPDATA%\Anthropic`, are not readable through the grant, but they are not denied either. A session that needs one names it in `filesystem.allowRead` or works in it as its working directory, just as it would with a directory outside the profile.